**Finding the hostname to approve for command-created machines in Claude Desktop**

Organizations that restrict Claude Desktop to approved SSH hosts must approve the machines their `sshHostCommands` tool builds. The name to match comes from the `hostname` line of `ssh -G`, run on a user's computer against a host that the tool printed:

```bash
ssh -G dev@devbox-1234.example.com
```

A pattern covering that hostname, for all machines the tool makes, goes in the `sshHostAllowlist` key. Desktop versions earlier than v18.35363.0 need a second pattern for the host as printed, minus any `user@` prefix, which here is `devbox-1234.example.com`.